Which discount applies to a refused request depends on how the request was made. With Managed Agents, no retry token can be redeemed, and the refused turn is handled by other means. With Resumable Messages, the resumption token accompanies the retry on another Claude model and gives an identical credit. Other Messages API requests use the token returned in `stop_details`, which is the fallback credit beta (`fallback-credit-2026-07-01`), a feature that exists on the Messages API alone.